# How to start a post-closing tracker with the integration-management skill

The corporate-legal plugin in Anthropic's claude-for-legal repository includes integration-management, a skill that tracks the legal work left after an M&A deal closes. Its Mode 1 creates the tracker.

**1. Run the command.** The `--deal` argument is optional.

```
/corporate-legal:integration-management --init [--deal [code]]
```

Initialization has three steps: loading deal context, reading the deal inputs, and building a workplan phased into Day 1, Day 30, Day 90 and Day 180.

**2. Supply the deal context if asked.** The skill directs Claude to open `deal-context.md` in the deal's folder, `~/.claude/plugins/config/claude-for-legal/corporate-legal/deals/[code]/`. Where no such file exists, Claude is to ask for five things and then write the file: the deal code name, the target company, the close date, the deal lead and outside counsel.

**3. Let the closing checklist carry over.** If `closing-checklist.yaml` is in the same folder, Claude is told to read it. Each item marked post-closing turns into a Day 1 or Day 30 workplan item and keeps the status it had on the checklist.

**4. Share the deal documents you have.** The purchase agreement (PA) is the best input.

**5. Read the summary.** It states the close date, the Required Consents deadline with the number of days remaining, and the date rep survival expires. It also counts workplan items, Required Consents and Desired Consents. Required Consents come from the PA schedule, while Desired Consents come from diligence and have no PA deadline.

**6. Continue with contracts.** The contract list has not been imported at this point. Run the skill with `--contracts` to load it, then with `--report` for the first status summary.